The connection test for third-party (3P) deployments was improved in Claude Desktop v1.52386.0 (2026-09-10) for gateways that require a TLS client certificate the device does not have. Its result began to say that the device did not present a certificate the gateway accepts, so the connection could not be tested. Previously the test reported the model as rejected in that situation.